**What `CLAUDE_CODE_PROCESS_WRAPPER` must point to**

`CLAUDE_CODE_PROCESS_WRAPPER` in Claude Code takes the absolute path of a launcher executable, and that executable must finish by calling:

```bash
exec "$@"
```

This call replaces the launcher with Claude Code. If the launcher starts but exits without that replacement, the session it was starting fails. In agent view, where background sessions appear as rows, the failed session's row says the launcher `must exec, not daemonize` and then shows anything the launcher printed.